A `refusal` stop reason closes off the current message thread, the beta Messages API feature that stores a conversation briefly. Hand-written code clears its saved response id and returns before adding the turn to its history, so the following turn goes out as a create request with the full conversation. On that turn, omit or rephrase the refused messages. One exception applies: a pending `tool_use` still needs its `tool_result`. In Python:

```python
if reply.stop_reason == "refusal":
    previous_id = None  # don't continue this thread
    return reply        # history is left unchanged
```